**How the "Claude for personal use" collection is organized**

A librarian named Tobias is putting together a handout for patrons who ask how to learn Claude. His draft is a jumble of titles, and he wants to sort it into material for beginners and material for building broader skill with AI.

Claude Academy's "Claude for personal use" collection already comes in two parts that match his plan.

The first part, "Start here," holds three items:
- Claude 101
- Getting started with Claude
- Explore what Claude can do for you

The second part, "Build your AI fluency," holds two:
- AI Fluency: Framework and foundations
- AI capabilities and limitations

Tobias can copy the two headings onto his handout and list the five titles beneath them, along with the collection's address, https://academy.claude.com/collections/claude-for-you.